One evening, a runaway test harness at an e-book publisher starts flooding Claude with requests. The on-call engineer lowers the test workspace's requests per minute by script, gets a successful reply, and sees traffic continue at the old pace ten minutes later.

The update didn't fail. A change to workspace rate limits made through the Rate Limits API (`POST /v1/organizations/workspaces/{workspace_id}/rate_limits/{rate_limit_id}`, an Admin API endpoint) takes effect within about an hour. In the meantime, the previous values still govern the workspace's requests. The delay covers any change, whether a cap is lowered, raised or cleared.

For the engineer, that means stopping the harness itself tonight rather than waiting on the new cap. For planned work, the change should be sent about an hour ahead. Setting these limits is not available on Claude Platform on AWS.